No Claude Tag API response shows whether Claude is following only the organization's Slack defaults in a channel shared across Enterprise Grid workspaces, though it might be. A read with inherited values can still say `true` for such a channel. That happens when the channel and its own workspace leave the on/off setting unset and another workspace of the Grid stores `true` for the same channel, a value that overrides the Slack defaults. The setting is `enabled`, the only one inherited across workspaces like this. The API is in beta for Claude Enterprise organizations only.